**Changing the tool set without a full cache rebuild**

Tools render first in a Claude API prompt, ahead of system and messages, so adding or removing a top-level tool definition invalidates the tools, system and messages caches together. Consider a coding agent that should lose its deploy tool once the release step is done. Leaving the top-level `tools` list as it is and sending a `tool_removal` block keeps the cache; a `tool_addition` block does the reverse job. One of two beta headers enables these blocks, `inline-tools-2026-09-15` or `mid-conversation-tool-changes-2026-07-01`, on supported models only (Claude Sonnet 5 is not among them).